File descriptor 9 is where a Claude Code self-hosted runner's wrapper script saves stdin when it must background the child Claude Code process, for example to keep a teardown trap alive. The wrapper then re-attaches stdin explicitly, because stdin is the runner's control channel and a bare `&` would sever it:

```bash
exec 9<&0   # the runner uses 3, and from v2.1.309 reserves 4 and 5
"$CLAUDE_RUNNER_CLAUDE_BIN" "$@" <&9 9<&- &
CHILD=$!
trap 'teardown' EXIT
wait "$CHILD"
```

Self-hosted environments are in public beta on Team and Enterprise plans.